Teams that ship mobile apps and want to automate, coordinate and monitor their releases with an AI agent need that agent to reach their release system. On the claude.com marketplace, the listing that covers this purpose provides AI agents with access to a user's Runway instance. That listing is the Runway (runway.team) connector for Claude.